**`compactBeforeNextTurn()` and `#compact_before_next_turn`**

`runner.compactBeforeNextTurn()` in the Claude TypeScript SDK and `#compact_before_next_turn` in the Claude Ruby SDK are methods on the tool runner object. Calling one lets your code choose the moment at which the conversation is compacted, that is, summarized. They are the alternative to automatic compaction at a token threshold in the SDKs for API version `2026-10-21`.

```typescript
runner.compactBeforeNextTurn();
```

```ruby
runner.compact_before_next_turn
```